A code editor plugin sees things that its assistant cannot: a file saved in another window, or the auto-approve switch being flipped. The plugin currently pastes these events into the chat as if the programmer had typed them.

On the Claude Messages API, mid-conversation system messages fit better. They are `role: "system"` entries appended to `messages`, supported on models such as `claude-opus-5-6`. They deliver what the application observes as operator-level facts, coming from the app rather than from the end user. Typical events are files changing on disk, a toggled auto-approve setting, a different set of available tools, or the remaining token budget falling below a threshold.

```json
{"role": "system", "content": "utils.py changed on disk since it was last read."}
```

Because the notice lands at the end of the history, the cached prefix before it still matches.